The Claude API betas `server-side-fallback-2026-07-01` and `server-side-fallback-2026-06-01` enable the `fallbacks` field, which retries a refused request on another model. Both are also fallback credit betas. As a result, a refusal has the token fields and can return a fallback credit token. The two features meet a limit on the request side: a fallback credit token isn't accepted in the same request as `fallbacks`.